**Can I attach my own encryption key to our main Claude Platform workspace as a trial and detach it next week?**

You can't detach it. With customer-managed encryption keys (CMEK), attaching a key to a workspace is permanent: the key can't be removed, and it can't be replaced with another one. On Claude Enterprise the equivalent step is adding the key to the organization, which is just as irreversible.

Note the scope of protection as well. Your key protects data written after it takes effect. Since there is no undo, treat attaching as a lasting decision for that workspace, or for the whole organization on Claude Enterprise, and confirm that you picked the right key first.